# How to manage request lifecycles in an MCP client over Streamable HTTP

These steps are for a Model Context Protocol (MCP) client using the Streamable HTTP transport at revision 2026-07-28, where responses can arrive as Server-Sent Events (SSE) streams.

## Finish a request that asked for input

A reply may be an `InputRequiredResult`, which is how Multi Round-Trip Requests (MRTR) lets a server ask for sampling, elicitation or roots. To continue:

1. Gather what its `inputRequests` ask for.
2. POST the original request again with the same params plus the corresponding `inputResponses`. For example, a `tools/call` first sent with id 1 goes out again with id 2.
3. Read the final result from the reply to the retry.

The answer is never POSTed as a JSON-RPC response, which clients must not send on this transport.

## Cancel a request

Close the request's SSE response stream. The server is obliged to read that disconnect as cancellation, and no `notifications/cancelled` message is expected. Since every request has a response stream of its own, closing one identifies exactly which request to drop. The server should halt the work as soon as it practically can and must send nothing more for that request.

## Keep a subscription open

After POSTing `subscriptions/listen` to receive change notifications, expect `notifications/subscriptions/acknowledged` as the first message on the stream. The stream then stays open, and either side can end it. Ignore SSE lines that begin with a colon, which servers may send as keep-alive comments. Resuming a stream with `Last-Event-ID` is not supported.